# Five Mistaken Beliefs About the `anthropic` Python SDK 1.x

**"`temperature` can always be rescued with `extra_body`."** As arguments to SDK calls, `temperature`, `top_p` and `top_k` break on 1.x, and the normal repair is deletion. Moving them to `extra_body` is reserved for a call that meets three conditions together: the code still sends API version `2023-06-01` after the upgrade, the call pins an older model, and it visibly depends on the setting.

**"Helper methods accept any `output_format`."** Only the helper form `output_format=Model` survives unchanged. A structured-output format written as a raw dict moves everywhere, helpers included:

```python
# 0.x:  output_format={...}
# 1.x:  output_config={"format": ...}
```

**"Bedrock clients default to `us-east-1`."** That was the 0.x fallback, which came with a warning. On 1.x, `AnthropicBedrock()` and `AsyncAnthropicBedrock()` raise `ValueError` when no region can be discovered from sources such as `aws_region=` or `AWS_REGION`. Guessing is the wrong fix: `"us-east-1"` should be hardcoded only when the owner confirms that the old default was the region in use.

**"`httpx2` is a typosquat."** A scanner may suspect an imitation of `httpx`, but the alarm is false. SDK 1.x depends on `httpx2` for HTTP. Pydantic publishes it (`github.com/pydantic/httpx2`, version line 2.x), and it is the maintained fork of `httpx` by the original author.

**"The Python version bump is one more mechanical edit."** SDK 1.x needs Python 3.10 or newer. Lifting the project's minimum Python version and its CI matrix is a decision for the project's owner, so it is proposed apart from the call-site changes.